**Validation and its limits in a Claude Enterprise MCP tunnel**

Before a request leaves for an organization's proxy, Anthropic checks the proxy's server certificate against the certificate authority (CA) that the organization added to its MCP tunnel. That validation is one of Anthropic's three duties. The others are limiting tunnel access so that nobody but Anthropic can send requests, and routing Claude's requests only to tunnels that the organization owns.

Validation is only as sound as the list of CAs it uses. An attacker holding both a connect token and a setup token can add a CA of their own, and a connect token plus a private key also suffices to run a proxy that Anthropic trusts. Protecting both tokens and the TLS private keys is the organization's job, done with its own secrets-management controls.

A foreign CA neither announces itself nor lapses with its token. Anthropic emails nobody when a CA changes, which leaves the organization to look out for CAs it never added. Revoking the token behind the addition doesn't end the trust, which continues until an Owner revokes the CA.

When the tunnel's **Certificates** list holds a CA that no one can account for, the organization works with an Owner through "Revoke an unused certificate". The opening check of that procedure excludes the case of an old CA still served by an install. If the check leaves the CA unexplained, the organization also carries out the response to a compromised MCP tunnel, whether or not the Owner revoked the CA. A suspected compromise must be reported to the organization's Anthropic account team.